**I just made an "edit for clarity" skill with Claude. I can test it by pasting another paragraph into the same conversation, right?**

Use a new chat instead. In the original conversation Claude can still see your rewrite and the rules, whereas in a new chat only the skill (the written instructions Claude opens when a job matches) carries over. If memory is on, turn it off for that chat only before you send your first message; the Help Center shows how. You should see an empty chat. Then give Claude a different example with the trigger phrase:

```
Here is a poorly written paragraph. Edit it for clarity.

[a second paragraph]
```